One setting served every job in a film post-production tool: renaming clips, drafting shot notes and untangling a continuity conflict across a whole feature. The quick jobs felt slow and costly, and the developer feared that a lighter setting would shortchange the hard one.

On Claude Fable 5, the control for this is effort, the primary lever for trading intelligence, latency and cost against each other. The levels line up with workloads:

- `high` is the default for most tasks.
- `xhigh` is for the most capability-sensitive workloads.
- `medium` or `low` is for routine work.

For the film tool, shot notes can stay at `high`. Clip renaming is routine and fits `medium` or `low`. The continuity analysis, where capability matters most, is the candidate for `xhigh`. All of these levels are worth considering on Claude Fable 5, chosen per workload.